Amara's brand team has written guidelines for advertisements in ordinary sentences. She is the developer who must turn them into logic, and she worries that a model asked to write that logic will produce rules that don't fit her data.

The compiler in Anthropic's "Content policy enforcement with Claude" cookbook covers both parts. Amara defines a field schema, the set of typed fields that describe a submission. Claude then turns each clause of the policy into rules over that schema.

Those rules are not accepted unchecked. A static validator tests every rule against the schema, and any problems it finds go back to Claude to fix. The outcome is a validated, versioned ruleset. The two Claude stages, compiler included, are in `pipeline.py` under `capabilities/content_moderation/` in the claude-cookbooks repository.